# Code review: reading the response after deleting a vault

A pull request adds a shell cleanup script that calls the Claude API's beta Delete a Vault endpoint (`DELETE /v1/vaults/{vault_id}`) and logs the result with `jq`. The script saves the response body in the variable `response`, then runs:

```bash
deleted=$(echo "$response" | jq -r '.id')
echo "Deleted vault $deleted"
```

**Comment 1: switch from `id` to `vault_id`.** The endpoint answers with a `BetaManagedAgentsDeletedVault` object, a confirmation made of three fields: `type`, `vault_id` and `id`. Of these, `id` is deprecated, and `vault_id` is its replacement. The change does not alter the log line, because `id` always holds the same value as `vault_id`. A successful call, HTTP 200, shows the duplication:

```json
{
  "id": "vlt_011CZkZDLs7fYzm1hXNPeRjv",
  "type": "vault_deleted",
  "vault_id": "vlt_011CZkZDLs7fYzm1hXNPeRjv"
}
```

**Comment 2: check that the body is a deletion confirmation.** The script prints "Deleted vault" whatever the response contains. In a `BetaManagedAgentsDeletedVault` object, `type` is always the string `"vault_deleted"`, so a test on that field tells the script that it received the confirmation object.

**Suggested revision:**

```bash
type=$(echo "$response" | jq -r '.type')
if [ "$type" = "vault_deleted" ]; then
  deleted=$(echo "$response" | jq -r '.vault_id')
  echo "Deleted vault $deleted"
else
  echo "Unexpected response: $response" >&2
  exit 1
fi
```

With the sample body above, the revised script prints `Deleted vault vlt_011CZkZDLs7fYzm1hXNPeRjv`, the unique `vlt_...` ID of the vault that was removed.